**Lab exercise: measure the tokens of a typed request**

In this exercise you send one prompt to `claude-opus-5-6` with the Anthropic TypeScript SDK (`@anthropic-ai/sdk`), print the answer, and read the token counts for that call.

*Setup.* Put your Claude API key in the `ANTHROPIC_API_KEY` environment variable. The client looks there by default, so `new Anthropic()` and `new Anthropic({ apiKey: process.env["ANTHROPIC_API_KEY"] })` produce the same configuration.

*Task.* Write this program, using the SDK's own types for the request and the response:

```typescript
const client = new Anthropic();

const params: Anthropic.MessageCreateParams = {
  max_tokens: 1024,
  messages: [{ role: "user", content: "Name three rivers in Europe." }],
  model: "claude-opus-5-6"
};
const message: Anthropic.Message = await client.messages.create(params);

for (const block of message.content) {
  if (block.type === "text") {
    console.log(block.text);
  }
}
console.log(message.usage);
```

*What to observe.*

1. `message.content` holds blocks, so the loop tests `block.type === "text"` before it reads `block.text`.
2. The final line prints the exact usage for this request. Its shape looks like `{ input_tokens: 25, output_tokens: 13 }`, with numbers that belong to your own prompt and reply.
3. Hover over `create`, `max_tokens` or `usage` in your editor. Methods, request parameters and response fields carry docstrings, and most modern editors display them on hover.

*Follow-up.* Lengthen the prompt, run the program again, and compare the two `usage` objects. `Anthropic.MessageCreateParams` and `Anthropic.Message` are two of the definitions that ship with the SDK, which covers every request parameter and every response field.